**If I disable the mode before Claude was ever told about it, does it still receive a "mode off" notice? And what if my UI fires the same toggle twice?**

No notice goes out in the first case, and the duplicate is ignored. Here is the method from `ModeAgent` in Anthropic's Python orchestration mode example for the Claude API:

```python
def set_mode(self, mode_on: bool) -> None:
    if mode_on == self.mode_on:
        return
    if not mode_on:
        if self._mode_announced:
            self._exit_pending = True
    else:
        self._exit_pending = False
    self.mode_on = mode_on
```

`set_mode(False)` sends nothing itself. It flags the exit notice `MODE_EXIT` only when the mode was already announced, and that notice travels with the next user turn as a mid-conversation system message (supported models and platforms only). Re-enabling the mode before that turn clears the flag, so the exit is never sent.